Recovery is the step Anthropic has to run after a customer restores a failed Amazon S3 bucket under Enterprise Frontier Safeguards (EFS, in beta), and it isn't guaranteed to succeed. Restore the customer-owned bucket as soon as you can. If Anthropic has been unable to write to it for more than about an hour, tell your Anthropic account team at once, then tell them again when the bucket works.